**Q: Can I run just the rule-based checks in the Claude for Healthcare fraud-detection skill and skip the AI part?**

You can. The skill calls that part the deterministic floor, and `scripts/screen.js` runs it alone. Pass three arguments: the path to `corpus.duckdb` (your loaded claims), the reference version such as `2026q3`, and the line of business such as `medicaid`.

```bash
node scripts/screen.js "$CLAUDE_HEALTHCARE_DATA/fraud-detection/data-cache/corpus.duckdb" 2026q3 medicaid
```

The command writes `referrals.json` into the run directory, at `$CLAUDE_HEALTHCARE_DATA/fraud-detection/out/run-*/referrals.json`. Here `$CLAUDE_HEALTHCARE_DATA` is the parent data directory, which defaults to `~/.claude/data/healthcare`.